The volunteer treasurer of a neighborhood garden club received a long PDF report on the city's park plans two days before a meeting. He started copying paragraphs into a notes file and shortening them by hand, and he is still on the first chapter.

Claude can do the condensing. According to the evaluation answers in the Claude Cookbook guide "Retrieval augmented generation" (July 2, 2024), PDFs can be uploaded so that Claude processes and summarizes them, which makes their contents easier to digest. The treasurer uploads the report and asks for a summary, for example: "Summarize this report and list the parts that mention community gardens." He can then bring the summary to the meeting in place of his half-finished notes.